For a real estate listing tool, Olumide designed one enormous answer format on day one: buildings containing units containing rooms containing fixtures, with nearly every field mandatory. His agent runs often end in `error_max_structured_output_retries`.

He is using structured outputs in the Claude Agent SDK, where the agent's final answer is validated against a JSON Schema and the SDK re-prompts on a mismatch until a retry limit. A schema with deep nesting and many required fields is harder for the agent to satisfy, and a schema too complex for its task is a typical cause of failure. The remedy is a focused schema. Olumide can begin with a few fields, such as address and unit count, then add complexity when he needs it. Before rewriting, he should check the `errors` list on the error result, since a model-fallback retraction ends in the same subtype.